Security, scalability and seamless integration with a financial institution's existing technology landscape are the three qualities that Anthropic attaches to Claude-powered AI agents built from its blueprints. The claim covers institutions beginning with a focused single-agent deployment as well as those growing into a sophisticated multi-agent ecosystem. Those blueprints are the reference architectures in Anthropic's financial services guide to building autonomous AI agents.